**Claude Fable 5.2 is the priciest current model, so it must know the most recent stuff, right?**

Price doesn't track recency in the current Claude lineup. The measure to look at is the reliable knowledge cutoff, meaning the date through which a model's knowledge is most extensive and reliable. Claude Opus 5.6 and Claude Sonnet 5.6 both reach October 2026. Claude Fable 5.2 stops earlier, at June 2026, the same month as Claude Haiku 5.5. So Claude Sonnet 5.6, at $2 / $10 per million input/output tokens, has a cutoff four months later than Claude Fable 5.2 at $8 / $40. If freshness of built-in knowledge decides your choice, Claude Opus 5.6 and Claude Sonnet 5.6 are the two with the latest date.